**Q: What happens in Brand Voice when our brand documents contradict each other?**

The plugin raises an open question. In Brand Voice, Tribe AI's plugin for Claude Cowork, open questions are surfaced for team discussion when the plugin meets ambiguity it can't resolve, such as conflicting documents, missing guidelines, or divergence between the stated and the practiced brand. One of the plugin's key design decisions is that open questions are "a feature, not a failure," and every ambiguity it surfaces includes a recommendation. The README describes the result as a "confirm or override" interaction: your team either accepts the agent's recommendation or overrides it.